A managing director will glance at a target company's summary page between two meetings, and her associate wants to know what standard that page should meet. The fsi-strip-profile skill, in the investment-banking plugin of Anthropic's anthropics/financial-services repository, sets one for strip profiles, the company profiles used in pitch books: the first page must pass a "30-second comprehension test" for a busy executive.

The page has two parts. At the top is a title in the form "Company Name (Ticker)", placed at x=0.3, y=0.2, w=9.4, h=0.35, measured in inches. Below it, a four-quadrant layout runs from y=0.6 to y=7.2. The skill's PptxGenJS example for the title is:

```javascript
slide.addText('Tesla, Inc. (TSLA)', { x: 0.3, y: 0.2, w: 9.4, h: 0.35, fontSize: 18, bold: true });
```

That example uses `fontSize: 18`, while the skill's font table lists 24pt for slide titles.